**I moved my Zoom Video SDK app from an npm install to loading the SDK from a CDN. What changes should I watch for?**

Two things, according to the Video SDK runbook in the partner-built Zoom plugin of Anthropic's `knowledge-work-plugins` repository. First, the SDK global is different between npm and CDN delivery: the runbook contrasts `ZoomVideo` with `WebVideoSDK.default`, so code written for one delivery method needs its SDK reference checked under the other. Second, in CDN/module setups it says to guard for SDK-load race conditions, meaning cases where your code runs before the SDK has finished loading. Both points fall under the runbook's "Confirm Delivery Method" step.